**How does BlueFlame AI describe its relationship with Anthropic, and who brings what?**

BlueFlame AI regards its partnership with Anthropic as crucial to realizing its long-term vision. COO Henry Lindemann described it as a pairing of two layers: Anthropic supplies horizontal technology, meaning general-purpose technology, and BlueFlame supplies a vertical application, one built for investment firms in particular. In Anthropic's case study of the company, Lindemann said this combination "delivers the best of both worlds to clients." BlueFlame's application uses Claude to bring institutional-grade analysis to lean investment teams.